New to her team, Chloe looks up an agent on Amazon Bedrock to learn what it can do. The tool list shows settings that nobody recalls writing, and three other fields come back empty.

The `anthropic_beta_bedrock_agent` data source in the public beta Anthropic Terraform provider retrieves a Managed Agents agent, and both observations fit how it reports one. The `tools` attribute lists the tool configurations available to the agent with every default filled in, which accounts for the unfamiliar settings. Alongside it, `skills` lists the folders of skills available to the agent.

The empty fields have meanings too. The `multiagent` attribute is the multiagent orchestration configuration, and it is null when the agent is single-threaded. Both `description`, which says what the agent does, and `system`, the system prompt, are null until set.

```hcl
output "tools" {
  value = data.anthropic_beta_bedrock_agent.team.tools
}
```